Fatima, a workplace tools administrator, has a list of Slack channel names where Claude should be configured. The developer writing the automation says he needs IDs, and she doesn't know where to look.

The Claude Tag API, a beta for organizations on a Claude Enterprise plan, sets up a channel from the workspace ID and channel ID that Slack itself uses. Fatima can read both by opening Slack in a browser and going to the channel. The address looks like this:

```text
https://app.slack.com/client/T01ABCD2EFG/C05HJKL6MNP
```

Here `T01ABCD2EFG` is the value for `workspace_id`, and `C05HJKL6MNP` is the value for `channel_id`.

Sometimes the first ID in the address begins with `E`. In that case she opens Slack with the workspace's own URL, which shows the ID that begins with `T`, and she passes that one to the developer.